**Claude Platform on AWS: own retention rules, or Anthropic's?**

Anthropic's. Claude Platform on AWS follows the same data retention policy as the first-party Claude API, and Anthropic is the data processor. Zero data retention (ZDR) is available on request through your Anthropic account representative, and it is enabled for each organization separately. HIPAA readiness, the arrangement for handling protected health information, applies to those eligible features that Claude Platform on AWS supports, and it has its own requirements and setup for this platform. Keep it distinct from Amazon Bedrock: there the cloud provider is the data processor, so Bedrock's own retention and compliance documentation is what applies.